# Worked Example: Two Failures in One Zoom MCP Session

A developer is using the Zoom plugin, a partner-built Claude plugin from the GitHub repository anthropics/knowledge-work-plugins. The goal is to find a past meeting and then create a file. For diagnosis the developer turns to "Common Errors — Zoom MCP Server", the guide in the plugin's zoom-mcp skill, which is organized into authentication, scope, search and retrieval, connection, and parameter and call-handling issues.

**Setup.** The developer notes the three MCP endpoints: Zoom MCP is at `https://mcp-us.zoom.us/mcp/zoom/streamable`, Zoom Docs MCP is at `https://mcp.zoom.us/mcp/docs/streamable`, and Whiteboard MCP is at `https://mcp-us.zoom.us/mcp/whiteboard/streamable`.

**Failure one: semantic search gives no useful results.** The query is a long phrase and the dates span only a few days. A narrow query and a narrow date window are both common causes, so the developer shortens the search terms and widens `from` and `to`. Another common cause is that AI Companion features were not enabled for the meetings in question, for which the guide recommends enabling Smart Recording and Meeting Summary. Some meetings are easier to locate through `recordings_list`, and the developer falls back to that tool.

**Failure two: an upstream `400 invalid param`.** The call to `create_file_with_content` includes a made-up `parent_id`, which matches a case the guide records as observed. The error shows that the MCP tool did reach the downstream Zoom API and that one of the passed arguments was invalid. The developer can either drop the bad argument or replace it with a valid value, and then retries the tool call.